**Q: Am I right that Anthropic's data-context-extractor skill only builds new skills, so I'd have to start over whenever ours is missing something?**

No, you don't have to start over. The data-context-extractor skill, part of the Data Analyst plugin in anthropics/knowledge-work-plugins, has two modes. Bootstrap Mode is the from-scratch path: Claude discovers your warehouse schemas, asks key questions and generates an initial data analysis skill with reference files. Iteration Mode handles the case you're describing. Claude loads the skill you already have, asks targeted questions about what is missing, and then appends or updates domain-specific reference files. Use Bootstrap for a new skill and Iteration whenever the existing one needs more context.